**We don't have an IPS target loaded for one household, so I figured the allocation flag would just drop off the alts brief. Is that what happens?**

No, the flag stays on the list. The alts-brief skill in Anthropic's Claude for Financial Advisors plugin covers the case in which a flag can't be evaluated because its input is missing, such as no IPS target, no cash balance or no as-of date. Claude is told to name the flag and say what is missing. The skill's reasoning is that a flag which silently disappears reads as "nothing to worry about here," and that is not the same message as "this couldn't be checked."